**Aren't Amazon Bedrock and Claude Platform on AWS interchangeable for this? I want Claude Sonnet 5.6 with compaction that keeps thinking.**

They differ for this feature. Compaction with preserved thinking, the Messages API beta in which thinking blocks in turns kept after the API's summary can stay valid, supports Claude Sonnet 5.6 on Claude Platform on AWS, and Amazon Bedrock doesn't list that model. The same split applies to Claude Fable 5.2 and Claude Opus 5.6.

Both platforms share Claude Fable 5.1, Claude Opus 5.5, Claude Sonnet 5.5 and Claude Haiku 5.5. Those four are Bedrock's entire list, and the three extra models bring Claude Platform on AWS to seven. For Sonnet 5.6 on AWS, use Claude Platform on AWS.